`https://bedrock.{region}.amazonaws.com/anthropic` is the address to which the SDK client sends Claude Managed Agents requests on Amazon Bedrock. Those requests are signed with the developer's AWS credentials. The offering is a beta, and AWS both operates it and bills for it. Because the rest of the Claude Managed Agents guides describe the Claude API, check what differs on Amazon Bedrock before following their steps.